Because the GLib main loop blocks, the example Zoom Video SDK bot on Linux uses a repeated check to notice that it has stopped. The check reads the `BotDelegate`'s `isRunning()` state. Returning `TRUE` means keep checking. When the bot is no longer running, the code ends the loop and returns `FALSE`, which removes the timeout source:

```cpp
if (!del->isRunning()) {
    g_main_loop_quit(g_loop);
    return FALSE;  // Remove this timeout source
}
```

The function doing this is `glib_timeout_callback`, defined in `main.cpp` of the partner-built Zoom plugin's Session Join Pattern example in anthropics/knowledge-work-plugins.